A 400 from `POST /v1/organizations/plugin_marketplaces/validate_repository` can come from a badly formed repository address: one over 2,048 characters, not on github.com, not `https://`, carrying credentials, using a port besides 443 or 80, or pointing at anything other than exactly `owner/repo` (ending in `.git` or `/` is fine). That address goes in `repository_url`, the required parameter that tells the Plugins API's Validate Plugin Marketplace Repository endpoint which public repository holds the marketplace. A well-formed URL for a missing or private repository yields a report instead. The API is for Claude Enterprise organizations only.